Farida is building a Claude Code plugin for a courier company's dispatch API. The access tokens it issues are short-lived, so any value she writes into the configuration soon stops working.

The MCP authentication reference in the plugin-dev toolkit (part of the mcp-integration skill in anthropics/claude-plugins-official) handles this with dynamic headers. MCP stands for Model Context Protocol. A `headersHelper` setting points to a script that prints the authentication headers as JSON:

```json
{
  "api": {
    "type": "sse",
    "url": "https://api.example.com",
    "headersHelper": "${CLAUDE_PLUGIN_ROOT}/scripts/get-headers.sh"
  }
}
```

The reference lists four use cases for dynamic headers: short-lived tokens that need refresh, tokens with HMAC signatures, time-based authentication, and dynamic tenant or workspace selection. Farida's problem is the first of these, so her script fetches a fresh token and outputs it in an `Authorization` header.